Keiko rewrote a tangled methods paragraph about RNA sample storage and likes the result. She wants Claude to edit future paragraphs the same way but can't name what she changed.

She can have Claude infer the rules and later turn them into a skill, a set of written instructions Claude opens when a job matches it. In one chat, she gives Claude both versions:

```
Here is a poorly written paragraph:
[original]

Here is my better rewrite of it:
[your rewrite]

Can you extrapolate the implicit rules I followed when rewriting this paragraph?
```

The list that comes back is a draft for her to judge. Keiko reads each rule, decides whether she agrees with it, and tells Claude which ones to change, which to drop and which to add. She asks Claude to make the skill only after that review.